**Our corporate egress proxy URL has a password in it. Where should that go for the self-hosted Agent Proxy?**

There is one recommended place for each platform. On a VM under systemd, put the URL in a file loaded with `EnvironmentFile=`, and make that file readable only by root. In Kubernetes, store it in a Secret and read it with `secretKeyRef`. On the VM, remember that an `EnvironmentFile=` file overrides every `Environment=` line, so later changes to the URL must be made in that file, followed by a restart of the Agent Proxy.